Hunting through the session methods for a way to hand over a spreadsheet, the developer at a solar-panel installer finds nothing that accepts the file's contents. The panels' output figures sit in `data.csv`, and an agent should analyze them. For Claude Managed Agents in the PHP SDK, the work is split between two parts of the client. The upload happens on `$client->files`, and the session that mounts the file is created on `$client->beta->sessions`. `FileParam::fromResource()` wraps an open file handle together with its content type.

```php
use Anthropic\Core\FileParam;

$file = $client->files->upload(
    file: FileParam::fromResource(fopen('data.csv', 'r'), contentType: 'text/csv'),
);
echo "File ID: {$file->id}\n";
```

The returned `$file->id` is the file ID. It is the value passed as `fileID` when the file is listed in the `resources` of `$client->beta->sessions->create()`.